After replacing its internal help desk tool, a university IT group has stopped all the containers that connected Claude to the old system. The connection still appears in claude.ai, and the developer who ran the shutdown isn't an Owner of the organization.

What remains in claude.ai is archiving the MCP tunnel, the third step of removal in Claude Enterprise. An Owner or Primary Owner does it. The Owner opens the tunnel's page from **Organization settings > Tunnels** (https://claude.ai/admin-settings/tunnels), revokes the tunnel's tokens, and then selects **Archive** in the three-dot menu at the top of the page.

Archiving is permanent, and it disconnects the tunnel's clusters and hosts. Before asking the Owner to proceed, the developer verifies that every install is stopped and that no cluster or host is meant to keep serving this tunnel.